One line of a candle maker's range sells reliably but is neither her top earner nor her fastest grower. She wonders whether it deserves a big campaign or should drop out of her posts. The retail boutique example of the content-strategy skill, part of Anthropic's Small Business plugin, treats such a category in a section called "Hold steady".

For the sample vintage clothing boutique, that category is high-waisted denim. It ranks third, at USD 9,800 over 18 months, and the brief calls it a "solid performer, 14% of revenue." The advice is short: "Maintain weekly rotation in feed; don't over-index." Denim therefore keeps appearing in the shop's feed each week without extra weight, while the heavy promotion goes to leather jackets and band tees. Applied to the candles, the pattern means regular posts and no special push.